**Q: So Anthropic sped up marketing approvals by having Claude sign off on blog posts so that lawyers can skip them?**

No, Anthropic's lawyers still read every blog post. The speedup is real by Anthropic's account: turnaround time for legal review of marketing content dropped from two to three days down to 24 hours after the Marketing Material Self-Review Tool went live. That tool lets marketers check a draft with Claude before submitting it to Legal. Anthropic says this self-review layer just clears the obvious issues, so that the lawyers' review time can go to the calls that require judgment.